**Code review: a Python progress tracker for multiagent Managed Agents sessions**

In a multiagent Claude Managed Agents session, a coordinator on the primary thread opens child threads for subagents. This Python branch runs after `client.beta.webhooks.unwrap()` has returned `event`. The functions `alert_oncall`, `mark_job_done`, `ask_user_for_input` and `archive_row` are the application's own.

```python
data = event.data
match data.type:
    case "session.status_terminated":
        alert_oncall(data.session_id)
    case "session.thread_terminated":
        mark_job_done()
    case "session.thread_idled":
        ask_user_for_input()
    case "session.deleted":
        archive_row(client.beta.sessions.retrieve(data.session_id))
```

*First branch.* Successful jobs will page the on-call engineer, since `session.status_terminated` is sent for sessions that complete as well as those that end in error. The other status events are not failures either: `session.status_rescheduled` means the session hit a transient error and is retrying automatically, and `session.status_run_started` accompanies each transition to `running`.

*Second branch.* The job is marked done too early. Only child threads produce `session.thread_terminated`, when the child finishes its work or the thread is archived. The primary thread's end arrives as `session.status_terminated`. A subagent counter also needs care, because `session.thread_created` covers both a newly opened subagent thread and a consultation of the session's advisor.

*Third branch.* Input is only one cause. `session.thread_idled`, also limited to child threads, fires too when the subagent is paused because the session reached its budget cap. If the entire session pauses there, `session.status_idled` fires as well, and the stream's `session.status_idle` event has `stop_reason: budget_reached`. The exception is another thread waiting on a tool ask, which takes precedence over the cap at the session level.

*Fourth branch.* The `retrieve` call has no object to return. A permanently deleted session cannot be fetched, so the handler should record the deletion from the event alone. The `.deleted` events for vaults, vault credentials, agents, deployments, environments and memory stores need the same treatment.